**We run the tunnel stack in two places for our Claude Enterprise MCP tunnel. I upgraded one and it came up fine. Am I done?**

Not yet. The upgrade steps apply to each install of the tunnel stack, so the second install needs its own pass: verify the release, rebuild any images you built, prepare the new release, and apply the change.

There's also a final step that coming up fine doesn't replace. After applying the change, test the tunnel with a tool call. That test closes the upgrade sequence, so run it for the install you already upgraded if you skipped it, and again after you upgrade the other one.